For access to Grafana dashboards, datasources and alerting from Claude, the Claude marketplace on claude.com lists a plugin built as an MCP server. That plugin is called the Grafana MCP Server. A user adds it to Claude from its marketplace page, which has an "Add to Claude" link. Dashboards, datasources and alerting are not its whole scope, because the listing's one-line description ends with "and more".